**Blast Radius: answering the pane**

Blast Radius is a Claude Code mod that stops a risky Bash call and opens a pane with two buttons: Proceed runs the command and Cancel refuses it. Pressing `1` chooses Proceed and pressing `2` chooses Cancel. Clicking a button works too, as does moving to it with Tab and pressing Enter. When the report appears in the band above the prompt, the `1` and `2` keys work only while the input is empty.